**After a successful Zoom OAuth token refresh, I should save the refresh token that comes back instead of keeping the one I had. Correct?**

Correct. The `/setup-zoom-oauth` skill, part of the partner-built Zoom plugin for Claude in Anthropic's knowledge-work-plugins repository, flags the opposite as a common mistake: "Reusing an old refresh token after a successful refresh instead of storing the newly returned one." Once a refresh succeeds, store the newly returned refresh token and stop using the old one.

The skill also names a broader error of the same kind, which is forgetting refresh-token behavior and token lifecycle handling. Its workflow addresses this directly, since the fourth of its five steps is to define token storage and refresh behavior for the Zoom integration.